# Worked example: finding an archived deploy bot with the Claude API

Priya administers an organization on Claude Platform and wants to know when a service account named `ci-deploy-bot` was archived and which actor archived it. The tool for this is List Service Accounts, `GET /v1/organizations/service_accounts`, which returns the service accounts of the caller's own organization. She holds an OAuth access token with the `org:admin` scope, which the endpoint requires; an Admin API key would not be accepted.

Her first request has no query parameters, and the bot is absent. That result is expected, because `include_archived` defaults to false and archived accounts are omitted. She turns it on and filters by name with `jq`:

```bash
curl -s "https://api.anthropic.com/v1/organizations/service_accounts?include_archived=true" \
    -H 'anthropic-version: 2026-10-21' \
    -H "Authorization: Bearer $ORG_ADMIN_TOKEN" \
  | jq '.data[] | select(.name == "ci-deploy-bot")
        | {id, type, organization_role, archived_at, archived_by_actor_id}'
```

Applied to the endpoint's sample response, whose actor ID is a placeholder, the filter prints:

```json
{
  "id": "svac_01SDCCSbTxrXDpWc1phhtcfK",
  "type": "service_account",
  "organization_role": "admin",
  "archived_at": "2019-12-27T18:11:19.117Z",
  "archived_by_actor_id": "archived_by_actor_id"
}
```

The `archived_at` and `archived_by_actor_id` fields answer her question. The output also shows an ID with the `svac_` prefix and the `"admin"` organization role. The sample entry has further fields that her filter dropped: `name`, `description`, `created_at`, `created_by_actor_id`, `updated_at` and `updated_by_actor_id`. If the bot were not on this first page, she would continue by passing the response's `next_page` cursor as the `page` parameter.